**`TaskList` in the Python Agent SDK**

`TaskList` takes no parameters, so its input is the empty dict `{}`. In the Claude Agent SDK for Python, it returns a `tasks` list:

```python
{
    "tasks": [
        {
            "id": str,
            "subject": str,
            "status": Literal["pending", "in_progress", "completed"],
            "owner": str | None,
            "blockedBy": list[str],
        }
    ],
}
```

Each entry's `owner` is a string or None. Default availability in Claude Code v2.1.268 and later is limited to Claude Opus 4.7, Claude Sonnet 4.6, Claude Haiku 4.5 and earlier models, with opt-in needed for every other model.